**Does the agent need a "please continue" nudge?**

Marcus maintains an internal tool for a property management firm. When an agent drafting market reports runs out of allowance, a manager approves more money. His code then increases the limit and queues a "please continue" note to wake the agent up.

The note can be deleted. In Claude Managed Agents (beta header `managed-agents-2026-04-01`), the allowance is a session budget, and a session that reaches it sits in `idle` with stop reason `budget_reached`. Once `sessions.update` raises the cap above the consumed list cost, the session moves back to `running` by itself and picks up the interrupted turn. No follow-up `user.message` is needed.

The whole approval step in the Python SDK (`anthropic>=0.121.0`) is one call, here setting $5.00 because amounts are in cents:

```python
import anthropic

client = anthropic.Anthropic()

client.beta.sessions.update(
    session.id,
    budget={"type": "limit", "max_list_cost": {"currency": "USD", "amount": "500"}},
    betas=["managed-agents-2026-04-01"],
)
```